**Planning a table for Claude Academy data**

One row per member and course is enough when you store Claude Academy enrollments read through the Admin API, since a member holds at most one enrollment in each course. The columns follow the record's fields: `id` (for example `acen_01JABCDEFGHXYZ`), `actor`, `course_id` (for example `acco_tk9do23ky8ac`), `course_title`, `status`, `created_at`, `updated_at` and `badge_issued_at`. Store the times as UTC, which is how they arrive. The remaining field, `type`, identifies the record as an `academy_enrollment`.